Signing in to the browser tab with the wrong account, or with another organization, causes a mismatch in the import from Claude for Government Web into Claude Desktop. The import expects your work account, and the work email address on your web app account must match the one on your Claude Desktop account. Return to the dialog, press **Sign in** a second time, and authenticate with that work account. The message that reports this mismatch reads "The account does not match your organization".